An application that sends messages or counts tokens through Claude Models on Google Cloud (Anthropic managed) needs more than read-only access, and so does one that manages files, batches, skills, or Claude Managed Agents resources. These actions fall under creating and changing workspace resources. The predefined IAM role that adds them on top of the permissions of `roles/claude.viewer` is Claude User, `roles/claude.user`, granted on the Google Cloud project.